**single-cell-rna-qc: tools named for downstream steps**

The single-cell-rna-qc skill in the bio-research plugin of Anthropic's knowledge-work-plugins repository names specific tools or methods for three of the steps that typically come after quality control of single-cell RNA-seq data. For ambient RNA correction it names SoupX and CellBender. For doublet detection it names scDblFinder. For normalization it gives two options, log-normalization (written "log-normalize") and scran.